**Q: Friday we cut our self-hosted Claude Managed Agents server over from `anthropic` to `vertex`. What should I clean up beforehand around fallback and regions?**

Do two things before the cutover.

First, remove the `inference.model_fallback` setting if you have it. It controls whether another Claude model may answer a request that a safety classifier declined, and only `anthropic` accepts it.

Second, look at the agents that pin an inference region with `inference_geo`, and confirm that the new provider runs in that region. After the switch those agents keep running and still display their region, but the server ignores it and gives no warning. New requests that set `inference_geo` are refused. The same preparation applies when you move to `bedrock`, `foundry` or `gateway`.